**What handles WebRTC beneath Zoom's pre-built video UI**

WebRTC, media processing and session management are the work of the Zoom Video SDK, which acts as the underlying engine in a web app built with Zoom's ready-made interface. What users see comes from five pre-built components: a settings panel, a participants list, a chat panel, a control bar and a video grid/gallery. The Zoom plugin for Claude places both the components and the engine in the app's frontend, inside the Zoom Video SDK UI Toolkit.